**Someone archived a Claude Managed Agents session while my tool was finishing, and the result send now fails. Crash, retry or give up?**

Give up on that event. Anthropic's TypeScript reference custom tool loop sorts `sessions.events.send` failures into three groups. It rethrows when the signal is aborted, when the error isn't an `Anthropic.APIError`, or on 401 and 403. It waits 10 seconds and retries on 408, 409, 429 and 5xx, counting a missing status as 500. Any other status below 500 drops the event, since a retry can't change that answer.

```typescript
if (signal.aborted || !(error instanceof Anthropic.APIError)) throw error;
const status = error.status ?? 500;
if (status === 401 || status === 403) throw error;
if (status < 500 && ![408, 409, 429].includes(status)) return; // drop it
await sleep(10_000, undefined, { signal });
```

`sleep` is `setTimeout` from `node:timers/promises`.